**Q: We call Claude through Amazon Bedrock. When Anthropic gives a retirement date for a model, is that our deadline too?**

Don't assume so. Anthropic's deprecation and retirement statuses and dates apply to four platforms:

- the Claude API
- Claude Platform on AWS
- Claude Models on Google Cloud (Anthropic managed)
- Microsoft Foundry

Amazon Bedrock sets its own schedule, as does Claude Models on Google Cloud (Google managed). The names are easy to confuse. Claude Platform on AWS follows Anthropic's dates while Amazon Bedrock doesn't, and on Google Cloud it depends on whether Anthropic or Google manages the offering. One example of the gap: Claude Sonnet 4.5 was retired on Nov 30, 2026, but Bedrock's `bedrock-runtime` still serves it.